Three clients of one freelance developer ask for the same thing: when the Claude API declines a request, try another model. The first wants the API itself to handle it. The second has an SDK-based app and wants a single switch. The third has business rules about what happens next.

A declined request is a refusal, marked by `stop_reason` set to `refusal`. Retrying it on another model is called fallback, and there is an approach for each client:

- **Server-side fallback** suits the first, because the API retries inside one request. It is in beta and accepts only permitted models.
- **Client-side fallback** suits the second, as one setting on the SDK client. It is also in beta, and each retry is another request.
- **Your own retry** suits the third, who needs custom logic. The developer writes it and redeems fallback credit to avoid paying for a second cache write.